**I deployed the Claude apps gateway on Cloud Run and used the `*.run.app` address as `public_url`. Why does sign-in get refused?**

The `*.run.app` URL resolves to a public IP address, and Claude Code's `/login` rejects a gateway at a public address. Put an internal load balancer in front of the Cloud Run service and set the gateway's `public_url` to that load balancer's `https://` origin.

There is one way to keep the Cloud Run URL. If `*.run.app` resolves privately on your network, through Private Service Connect together with a Cloud DNS private zone, you can use it as `public_url`.